**Worked example: the commercial rates questions in Claude for Manufacturing**

A plant manager reaches group 10 of the setup interview run by the `onboarding` skill of the Claude for Manufacturing plugin. This group captures the actual values of four commercially sensitive items: labor rate, burden rate, margin rules and downtime cost per hour.

Before asking anything, the skill has Claude check the four `MFG_*` environment variables by name, without printing them. Any variable that is set is recorded as *set in environment* and is not asked about. In this example none is set.

The labor and burden question comes with a disclosure. The manager hears that the rates will be saved in the plant profile, that "Anyone at the plant who can see this plugin's memory can read that profile, and the numbers never go on a customer quote," and that IT can set them as environment variables to keep them out of the profile entirely.

Margin follows, in plain words and with nobody asked to write JSON: "What margin do you usually quote at? And is there any customer, or any kind of job — prototypes, rush work — where it's different?" The manager gives a usual margin and a different one for prototypes. These are recorded in the shape of `MFG_MARGIN_RULES`, which takes a `default` plus `by_customer` and `by_job_type` overrides.

Next the manager supplies a figure for an hour of downtime, which lets the morning report price a stoppage in dollars rather than minutes. The skill asks for this number and never computes it from labor and burden, because that calculation leaves out lost contribution and the cost of the missed commitment.

The manager has not given a name, and the skill forbids inferring one, so the question is "And who should I put down as the source for these?" On an explicit yes, each rate is written as confirmed with that name and the date.